Someone who wants to set up an AlloyDB Omni database, open a connection to it, or work with the data stored in it can find a plugin for those tasks in the Claude plugin marketplace. That plugin shares its name with the database and is called AlloyDB Omni. It is marked as Anthropic verified, and its page sits at the address claude.com/marketplace/plugins/alloydb-omni.